**MCP sessions in the Model Context Protocol**

An MCP session was the way older versions of MCP (Model Context Protocol) put a series of tool calls into one group. The current version of MCP has no MCP sessions. This matters when Claude calls several of a server's tools in a row and one tool needs something that another tool made, such as an `add_room` tool that books a room for an event started by `create_event`. An MCP server built for the current version needs its own method for telling which tool calls belong together. The usual method is a handle, an ID that the server returns and Claude passes back in later calls.